A particular institution or an Institutional Review Board (IRB) may have requirements that a standard protocol format does not address. Writers using the clinical trial protocol template from the clinical-trial-protocol skill in Anthropic's anthropics/healthcare repository describe such matters, along with any other consideration not covered elsewhere in the template, under 10.2 Additional Considerations.